**Q: I've been sketching a process with Claude and already have a Mermaid diagram. Am I right that the Zoom whiteboard plugin can only make blank boards, so I'd have to redraw it?**

No, it does more than that. Zoom Whiteboard for Claude, a plugin in the Claude marketplace, can generate whiteboards from Mermaid scripts, which are diagrams written as text. The plugin brings Zoom's whiteboard collaboration into Claude conversations, and its listing describes three abilities. It uses the context of your conversation to create whiteboards, it generates them from Mermaid scripts, and it lists or retrieves existing whiteboards on demand. In your case, the Mermaid script is something the plugin can turn into a Zoom whiteboard.